# How to take part in the MCP Security Interest Group

Anyone can participate in the Security Interest Group (Security IG) of the Model Context Protocol (MCP) community.

**1. Join the channel.** The group lives in `#security-ig` on the MCP Contributors Discord. Conversation there is asynchronous and continues between calls.

**2. Check that the topic belongs.** Leave out two kinds of material. Step-by-step hardening instructions for one host application or cloud platform are documentation for that product, not protocol work. Competitively sensitive or non-public business information is excluded under the MCP Antitrust Policy.

**3. Add the topic to the agenda.** Each monthly call has an agenda assembled in `#security-ig`. The facilitators post a call for agenda beforehand, and anyone can add items. The two initial facilitators both work at Anthropic: Den Delimarsky (@localden on GitHub) and Paul Carleton (@pcarleton on GitHub).

**4. Expect a handoff.** The Security IG triages what is raised on Discord or GitHub and passes it to whichever group owns it. Depending on the subject, that can be the Auth IG, the Tool Annotations IG, the Transports Working Group, the Registry Working Group or the maintainers of the MCP SDKs.

**5. Stay involved.** The group is looking for contributors who engage with proposals and help move the work along, not for observers. Notes from the 45-minute monthly call are posted in GitHub Discussions under the category "Meeting Notes - Security IG".